**If a drag call in Claude's browser toolset doesn't say which tab it's for, it just lands on whichever tab is active, correct?**

Correct. In the Claude Messages API's browser toolset, the inputs for `left_click_drag` and `left_mouse_down` both accept `tab_id`, an optional field that can be a string or null. It names the tab to act on, and when it is omitted the action defaults to the active tab. To direct one of these tools at a particular tab, include that tab's ID in the input. Here is a `left_mouse_down` input with a placeholder ID:

```json
{
  "target": {"type": "coordinate", "x": 40, "y": 90},
  "tab_id": "<tab id>"
}
```